**Synchronous tool function in a Managed Agents client: which spawn?**

*My custom tool wraps an old synchronous library, and my approval step waits for keyboard input. Rust, Claude Managed Agents beta. How do I get them out of the event loop?*

Run both with `spawn_blocking`. The choice depends on the kind of code: slow custom tools (tools that your client executes) and approval steps generally move into `tokio::spawn`, but blocking code goes to `spawn_blocking` instead. A synchronous library call and a wait for keyboard input both count as blocking.

The goal is the same in either case. The loop that calls `stream.try_next()` on the session's event stream must keep reading while the slow work runs. If that work stays inline in the loop's `match`, the client answers only one call at a time.